Yardi Virtuoso is a plugin listed in the Claude marketplace under the tagline "Real-time Yardi data & insights". Its listing describes the plugin as providing secure, real-time access to Yardi data and tools through Claude. Two kinds of access are named there, access to data and access to tools, and Claude is the channel for both.